Whichever dashboard Kenji opened last tends to decide his opinion of a customer. Strong logins look healthy on Monday; a sour survey comment looks dire on Wednesday. He manages accounts for an education platform and wants a steadier read.

In a Claude Cowork account health prompt, he should name the sources to be weighed together: usage, tickets, NPS (Net Promoter Score) and the success plan. Listing all four makes Cowork weigh health across product, support, sentiment and goals. He should also keep the success plan and the usage export in the working folder, the folder on his machine that Cowork reads from. With both there, the health call is measured against the goals Kenji actually agreed with the customer. His prompt can begin: "From the usage data, open Zendesk tickets, NPS responses, and success plan for Northwind, write the account health summary."